Writing small code snippets and getting suggestions was the least commonly reported use of coding agents, at 32% of organizations. Larger jobs ranked as high or higher: 35% used agents for boilerplate code and snippet suggestions, 35% to guide critical architecture decisions, 40% to build complete features with limited human review, and 42% to lead development with humans in the loop. The ranking is drawn from Anthropic's 2026 State of AI Agents Report.